**What's Claude supposed to do if it wants to draw one more shape while polishing a canvas-design piece?**

It is supposed to stop. Anthropic's canvas-design skill, found in the anthropics/skills repository on GitHub, addresses this impulse in its "FINAL STEP", the second pass that Claude takes over a finished poster or artwork. If Claude's instinct during that pass is to call a new function or to draw a new shape, the skill tells it to halt and ask itself a question instead: "How can I make what's already here more of a piece of art?" This matches the skill's wider direction for refinement, which is to avoid adding graphics and improve the composition that already exists.